**Must project owners share their projects with me before my script can label them?**

Sharing isn't required. With the project tag endpoints of the Admin API (beta, for eligible Claude Enterprise organizations), an Enterprise Admin API key reads and sets project tags on private claude.ai projects too. The key reaches further than a person does, so account for that when deciding who holds it.

Your primary owner creates the key in claude.ai, in the organization that holds the projects. It needs `read:project_tags` for `GET` requests and `write:project_tags` for `POST` requests.

The reach has limits. Requests return a `404` error for projects protected with trusted devices, deleted projects, other organizations' projects, and projects that claude.ai creates for a feature of its own, among others.